John Albert, an Anthropic business development rep, advises teams adopting Claude to "Keep a person on every send." He describes how this works on Anthropic's business development team in his August 7, 2026 article: Claude can generate the drafts, but the reps still read them, edit them and send them. The team's hourly inbox skill follows this pattern, leaving drafted replies for the rep to review.